Stale deals are one example of the risks that Claude can flag when it examines how healthy a sales pipeline is. The same review ends with a weekly action plan for the user. Pipeline health analysis, risk flags and the weekly plan all come from a single command in the Sales plugin, which is listed in the Claude marketplace:

```
/pipeline-review
```